A developer-experience engineer wants one script that greets each Claude Code session differently: a full briefing for a fresh start, a brief update on a return visit. He needs to know what the script can learn about the session.

A `SessionStart` hook, which Claude Code runs when a session starts or resumes, receives JSON input describing it. Besides the common input fields, that input holds `source` and, optionally, `model`, `agent_type`, and `session_title`. An excerpt looks like this:

```json
{
  "hook_event_name": "SessionStart",
  "source": "resume",
  "model": "claude-opus-5"
}
```

`source` tells how the session started and uses the same values as the event's matcher: `"startup"`, `"resume"`, `"clear"`, `"compact"`, or `"fork"`. His script can branch on it. The other three fields are optional, so the script has to cope with their absence.